The telescope control program used by an amateur astronomy club runs on the observatory laptop as a child process and talks over standard input and output. A member wants Claude to aim the telescope, but the request format he found asks for a URL, and this program has none.

He was looking at the `mcp_servers` parameter of the Messages API, which belongs to the MCP connector (beta). It is meant for remote Model Context Protocol (MCP) servers that are accessible by URL, in cases where only tool support is needed. A local stdio server falls outside that. For such a server, the app manages its own MCP client connection and uses the Anthropic SDK's client-side MCP helpers, which convert MCP types to Claude API types. In Python, `pip install "anthropic[mcp]"` (Python 3.10 or later) installs them, and `async_mcp_tool(tool, mcp_client)` converts each tool for `client.beta.messages.tool_runner()`.